"Schedule should look sensible" is the only quality bar an aquarium's developer has written for the feeding schedules an agent generates. He needs to know what form a proper checklist takes and how to hand it over.

For an outcome in Claude Managed Agents (beta), a graded task sent as a `user.define_outcome` event, the checklist is the required `rubric`. It is Markdown with explicit criteria that can each be graded independently, such as "CSV has one row per tank". The grader scores every criterion on its own, so vague wording produces noisy loops.

There are two ways to pass it, shown here as Python SDK event fields. Inline text:

```python
"rubric": {"type": "text", "content": RUBRIC_MD}
```

Or a reference to an uploaded file:

```python
"rubric": {"type": "file", "file_id": rubric.id}
```

Here `RUBRIC_MD` is the Markdown string, and `rubric` is the object returned by the upload.